`block_ms`, `reclaim_older_than_ms` and `drain` are options on the work poller for Claude Managed Agents self-hosted environments, the Python SDK iterator that claims items from Anthropic's work queue. `block_ms` accepts values from 1 to 999, or `None` for non-blocking polling. `reclaim_older_than_ms` re-claims items that were leased to a dead worker. `drain` makes the poller stop once the queue is empty.

```python
client.beta.environments.work.poller(
    environment_id=environment_id,
    environment_key=environment_key,
    block_ms=None,
    reclaim_older_than_ms=2000,
    drain=True,
    auto_stop=False,
)
```